**How does the Acme Insurance manual in the desk_agent eval handle exclusions when a relative is involved, and does every exclusion deny the claim?**

Step 9.2 of the fictional manual in desk_agent, from Anthropic's claude-cookbooks, applies the Section 4 exclusion table, including the limits written into each row. EXCL-08 never applies to a family member living at the named insured's address, but it does apply to family members living elsewhere and to people who are not family. A named excluded driver falls under EXCL-03 whatever their relationship or permission. EXCL-05 does not apply when endorsement END-CU-22 is on the policy. An exclusion that reaches the whole loss gives the verdict DENY, while EXCL-04 and EXCL-10 only remove or limit individual estimate lines.